To give a new Word comment a parent comment, Claude passes the parent's ID when following the docx skill in Anthropic's anthropics/skills repository. The document has already been extracted to a folder such as `unpacked/`, and the command lists that folder, then the text of the comment, then the ID. The option carrying that ID is `--parent`, and the script that accepts it is `scripts/comment.py`. Without the option, the form is `python scripts/comment.py unpacked/ "<comment text>"`.

```bash
python scripts/comment.py unpacked/ "Agreed" --parent 0
```